Giving an end customer zero data retention (ZDR) instead of Enterprise Frontier Safeguards (EFS) involves separate terms and a separate workspace, but the eligibility mark is the same one used for EFS. That sharing determines where a platform looks up a ZDR customer's status: it appears under the EFS program, in `programs.efs.status`, written `Programs.Efs.Status` in C# and Go.